**A Plugin's `name` in the Plugins API**

`name` is a Plugin's lowercase identifier, unique within the plugin marketplace that holds it; that marketplace is identified by `marketplace_id`. How stable `name` is depends on ownership. For an organization-owned Plugin it is fixed for the Plugin's lifetime. For a member-owned Plugin it changes when the owner renames the Plugin in claude.ai, although the Plugin's `id` stays the same. The Plugins API is available to Claude Enterprise organizations only, not to Claude Console organizations or those with HIPAA readiness enabled.